A bookkeeper for a small print shop wants to know where an approved paper order will be recorded, so she can check the supplier's bill later. Step 3 of the `restock` skill in Anthropic's Small Business plugin splits the record between two skills. `inventory-planner` keeps the approved purchase order (PO) itself: vendor, line items, quantities, prices and expected date. It is saved and handed to the owner as the record of what was ordered. `ap-processor` takes a coded memo rather than the PO. It receives the vendor, the PO number, the total, the expected date, and the account, class and job the spend belongs to. It produces a coded memo filed against the vendor, so when the bill lands the price and quantity can be checked against what was actually approved.